Striped rows in tear sheets from the S&P Global plugin follow a simple rule: a body row with an odd index is filled F2F2F2 and the rest are white, with `ShadingType.CLEAR` as the shading type. Cells are padded 40 vertically and 80 horizontally, and thin CCCCCC lines (single style, size 1) surround them on top, bottom, left and right. The whole table fills 100% of the width. These settings are built into the tear-sheet skill's `createTable` function.

```javascript
return new Table({
  rows: [headerRow, ...dataRows],
  width: { size: 100, type: WidthType.PERCENTAGE },
});
```